**How did RAINN get crisis support running for a university in just one week?**

William Bondurant, CTO of RAINN (the Rape, Abuse & Incest National Network), credited Claude Code. He told Anthropic that a university approached RAINN while expanding services for students affected by sexual violence on campus, but its timing shifted and it wasn't sure exactly when it would be ready. Claude Code let RAINN move on the university's schedule. Once the university gave the go-ahead, his principal engineers tasked Claude Code with building the connectors, and RAINN deployed a full WhatsApp, text and phone service within a week. "That velocity is not something I could have delivered otherwise," Bondurant said.